**The f(n) ≤ cn example in the math-olympiad skill**

The math-olympiad skill in anthropics/claude-plugins-official illustrates removing a case split with the task of proving f(n) ≤ cn for a constrained function f. The proof splits on a prime p dividing f(n). One branch closes by index arguments in (ℤ/p^e)*, and the other resists. The fix is to plug the hypothesis "p | f(n)" back into the governing equation, which implies f(p) = p. A Fermat+Dirichlet argument then kills both branches in three lines.